**Memory tool backends**

The memory tool in the Claude API, which keeps files for Claude between sessions, is a client-side tool. Storage is therefore controlled by the developer's own implementation, called the memory backend. Four SDKs offer helper classes or functions for writing that backend: Python, TypeScript, Java and C#. The helpers assist with the implementation, and control of storage stays with the developer.